A platform architect at a retail chain manages a sprawling set of tools for Claude: wrappers for internal APIs, database operations, and connectors to outside vendors. He has seen a demo built on weather and finance tools and wonders whether the idea suits real company systems.

The semantic tool search pattern in the Claude Cookbook recipe "Tool search with embeddings" is meant for such libraries. It can be applied to domain-specific tool libraries, including internal APIs, database operations, internal systems and third-party integrations. Teams managing large tool ecosystems, where context efficiency is critical, use the pattern in production. To adopt it, he would place his own definitions in the tool library instead of the recipe's 8 demonstration tools and give Claude a single `tool_search` tool that returns relevant ones on demand. The recipe is written in Python with `claude-sonnet-5-5`.